Whether a group's decision is binding in the Model Context Protocol (MCP) project depends on the kind of group. Non-binding output reached by rough consensus comes from an interest group. Binding decisions, limited to the group's scope, come from a working group, which tries lazy consensus first, moves to a formal vote second and escalates to Core Maintainers last, without skipping ahead. The same sequence is available for internal decisions to any interest group that has adopted the WG Member tier.